**`programs.efs.status` and feature `status` values**

`programs.efs.status` is the overall Enterprise Frontier Safeguards (EFS) status on a customer's Claude Platform user profile, and it takes one of three values: `pending`, `active`, or `rejected`. Beside it, `programs.efs.features` says what the EFS approval covers. Every feature listed there carries a `status` of its own, drawn from a different set of two values: `active` or `inactive`.